A seed company wants a complete inventory of the Message Batches (arrays of Claude requests submitted together) that it has created for packet descriptions. Its developer knows that the results come back in chunks and starts designing cursor bookkeeping.

List methods in the Claude API are indeed paginated, but the Anthropic Python SDK hides the paging behind an ordinary loop. Iterating over the list call yields items across all pages, and the SDK fetches further pages automatically as needed:

```python
from anthropic import Anthropic

client = Anthropic()

all_batches = []
for batch in client.messages.batches.list(limit=20):
    all_batches.append(batch)
print(all_batches)
```

The loop does not stop after 20 batches just because `limit=20` was passed. In async code with `AsyncAnthropic`, the same loop is written as `async for batch in client.messages.batches.list(limit=20):`.